**If a self-hosted Claude Code runner gets kicked out of its pool, what happens to the sessions it had? And is it logged?**

It is logged in the Compliance API feed (`GET /v1/compliance/activities`) as `claude_code_runner_deleted`, which records that a self-hosted runner was forcibly removed from its pool. Sessions assigned to that runner were returned to the pool queue, with one exception: a session that had already been requeued repeatedly was marked stuck instead of being requeued again. The activity names the removed runner in `runner_id` (for example "ccrunner_01HX...") and can name the pool it was removed from in the optional `runner_pool_id` (for example "ccpool_01HX...").